**Trying a header to unlock a player's message**

A trivia-game studio calls Claude through Claude Models on Google Cloud (Anthropic managed) and sends each player's turns with a user profile. One flagged turn wouldn't load, so a developer added the player's profile ID as a request header. After that, every read failed.

Both symptoms are expected. The Safety Cases API, in beta as part of the Compliance API, reads messages listed in a Safety Case, Anthropic's notice of flagged messages. On this platform and on Claude Platform on AWS, it can't read a message sent with a user profile, and any message read that sends the `anthropic-user-profile-id` header fails.

Remove the header so that reads of messages without a profile work again. For the player's turn, use the message's Transcript file in the workspace's Case bucket, provided that the workspace has one.